**Q: Our Bing numbers moved a lot and nobody on my team can say why. Which part of Microsoft Ads Optimizer would help figure that out?**

Use the skill named microsoft-ads-account-audit. It is one of the 11 read-only agent skills in Microsoft Ads Optimizer, the Claude marketplace plugin made by Automations.app. The listing says that this skill audits Microsoft Advertising (Bing Ads) accounts and diagnoses material changes in pay-per-click (PPC) performance. Its diagnosis spans four campaign types: Search, Shopping, Performance Max and Audience.